**Q: I found a HIPAA settings example in the anthropics/claude-code repository. Am I right that its files take effect even when the HIPAA configuration isn't active?**

Yes, that's correct. The example, documented in `examples/settings/README-hipaa.md`, says its files apply whether or not the HIPAA configuration is in effect. It supplies two samples, one to deploy as `managed-settings.json` and one as `managed-mcp.json`. They are written for an organization that has the HIPAA configuration applied and wants to limit how the content of Claude Code sessions can leave a developer's computer. In the repository the samples are named `settings-hipaa.json` and `managed-mcp-hipaa.json`, and they take their managed names when you deploy them.